**A test that expects the result to come next**

The integration tests for a veterinary booking assistant assert that the event following a tool call is that call's result. After the developer created Claude Managed Agents sessions with `async_tools` set to `{"type": "enabled"}`, those tests began to fail intermittently.

The assertion is what's wrong. Async tools, in beta on select models, let the agent continue while calls run, so events from its other work can come between a call and its result. The event types for a call that runs are unchanged, but adjacency can't be assumed.

The production client needs the same review. A call "waits on you" when it needs a confirmation or a result from your application, and the client has to answer each such call when that call's event arrives. A client written before async tools were enabled might need an update.